A business that is growing steadily should get a report that sounds steady, with no invented urgency. And an owner who has already invoked a growth check shouldn't be asked again whether data may be pulled, because the invocation is enough for the run to begin. Both instructions to Claude appear under "What not to do" in growth-pulse, the skill in Anthropic's Small Business plugin that answers whether an owner's growth engine is working.